Targets versus actuals and associated grants were among the things that local teams began tracking after modifying a Claude-built visualization template themselves. The template had been made by Kristy Crabtree and the Regional Measurement Advisor, and Crabtree said that comparable tech projects would normally take a lot more coaching. She credited the teams' better ideas to their being health professionals working with measurement professionals. These were the International Rescue Committee's teams in its Burkina Faso pilot, described in a Q&A with Anthropic.